**Q: I've mocked out refunds and emails for a new eval runner. I figure I should test those mocks on their own before any model call. Is that what the single-agent-loop-kit expects?**

Yes. The Baseline step of Anthropic's single-agent-loop-kit calls such mocks stand-ins, and it says that before a new runner meets a model, it should be run once with no model in the loop. In that run each stand-in for a write is called directly, followed by a check that nothing real changed. The kit later runs a probe, a small trial of the cheapest task and the expected heaviest task ahead of the full baseline, and the step says that the probe should not be the first time a stand-in is exercised.